Server-side fallback on the Claude Messages API (beta) retries a refused request on a fallback model, and each attempt counts against the rate limits of its own model. A retry therefore needs capacity on the fallback model. When that model has no room, the caller gets the refusal. For example, an app that requests `claude-opus-5-5` and names `claude-opus-5` in `fallbacks` should size its Claude Opus 5 limits for the number of refusals it expects.